Members of a knitting community post photos of their swatches, each hosted at its own link. To add an "identify this stitch" feature with Claude, the site's developer has outlined three chores: fetch the photo, encode it, work out its format.

Because every swatch already has an address, the `url` source type in the Claude Messages API is the shorter route. The image block's `source` holds just the type and the link (Python):

```python
content = [
    {"type": "image", "source": {"type": "url", "url": swatch_url}},
    {"type": "text", "text": "Which stitch pattern is shown here?"},
]
```

Anthropic's vision example for the Messages API shows the difference. Its `base64` option first downloads the picture and encodes it, then supplies `media_type` and `data`. Its `url` option hands over the address unchanged and performs neither step. The linked photo should be JPEG, PNG, GIF or WebP, the four supported formats.